Two requests to a spreadsheet formula helper look alike in length, yet one consumes far more output tokens than the other. One user asked how to sum a column; another wanted a nested lookup repaired. The developer's capacity forecast multiplies request volume by a single fixed reasoning figure, and it keeps missing.

The helper runs on the Claude API with adaptive thinking, the mode in which Claude determines its thinking allocation dynamically. Because Claude makes that allocation itself, the number of thinking tokens changes from request to request, and no constant describes it.

A better forecast starts from measurements. Every response reports what the request consumed in its `usage` field, so the developer can log that field across real traffic and plan around the observed range. The range matters because thinking tokens are billed as output tokens, fall within `max_tokens`, and count toward rate limits.